**Most flexible executor for comparing advisors**

*I want to benchmark lots of advisor models while holding the main model fixed. Which main model limits me least?*

Pick `claude-haiku-4-5` or `claude-sonnet-4-6` as the executor, meaning the request's top-level `model`. With the Claude API advisor tool (beta), these two have the widest choice of advisor, the model named in the tool definition. Both accept these 17:

- Mythos and Fable: `claude-mythos-5-2`, `claude-fable-5-2`, `claude-mythos-5-1`, `claude-fable-5-1`, `claude-mythos-5`, `claude-fable-5`
- Opus: `claude-opus-5-6`, `claude-opus-5-5`, `claude-opus-5`, `claude-opus-4-8`, `claude-opus-4-7`, `claude-opus-4-6`
- Sonnet: `claude-sonnet-5-6`, `claude-sonnet-5-5`, `claude-sonnet-5`, `claude-sonnet-4-6`
- Haiku: `claude-haiku-5-5`

`claude-haiku-4-5` itself is absent, so it can't advise. An advisor that requires data retention, such as Claude Opus 5.6, returns a 400 when the organization doesn't meet that requirement; use `claude-opus-5-5` there.